**A 400 error from disabling a web tool on Amazon Bedrock**

Suppose an agent definition written for the Claude API turns off a web tool in its built-in toolset, and you send it to Claude Managed Agents on Amazon Bedrock, which is in beta. The request fails with a 400 error. The cause is that neither web search nor web fetch is offered on Amazon Bedrock, and any mention of either is rejected, whether it enables or disables the tool. The fix is to remove those entries from the agent toolset's `configs` field, which the C# and Go SDKs spell `Configs`.